**Console or API for managing Claude workload federation: when is it worth switching?**

*So far I've added every rule by hand, and it's getting tedious now that each new repo needs one.*

Move to the Claude Admin API when you want your Workload Identity Federation (WIF) configuration stored as infrastructure as code, provisioned from CI, or reproduced across organizations. The manual part shrinks to one federation rule, created in the Claude Console, that grants a single trusted workload the `org:admin` scope. A GitHub Actions workflow in your infrastructure repository is a typical choice. From then on, that workload can manage federation issuers and every workspace-scoped federation rule through the API. Match that admin rule to one exact workload identity, because the scope covers the whole organization.